The Finaloop plugin for Claude lists nine tools on its Claude marketplace page. In the order shown, they are `get_fdql_syntax`, `list_datasets`, `get_dataset_schema`, `list_my_companies`, `execute_query`, `get_distinct_values`, `get_sample_rows`, `open_transactions_requiring_input` and `open_integration_connection`. Finaloop is the plugin whose listing offers to let users run their business from a Claude conversation on accrual-grade accounting data.